Dmitri edits technical manuals for a maker of industrial pumps. He wants an agent to write release notes each week, and he wants the result checked against his standards and revised before it is handed back.

The `anthropic_beta_deployment` resource in the Anthropic Terraform provider supports this with a `user_define_outcome` event in `initial_events`, the list of events each new session receives right after creation. The event has three optional attributes. `description` says what the agent should produce and serves as the task specification. `rubric` says how to grade the outcome. `max_iterations` caps the eval→revision cycles before giving up.

```terraform
{
  user_define_outcome = {
    description    = "Write release notes for this week's firmware changes."
    max_iterations = 5
    rubric = {
      text = { content = "Each change names the affected pump model." }
    }
  }
}
```